Placing an order, replacing an order and canceling an order are three actions that one crypto plugin in the Claude marketplace explicitly does not perform. Claude can use it to view working and finished orders, exchange balances and live market data, and every tool on its list carries the `revx_get_` prefix, for example `revx_get_active_orders`. That lookup-only plugin is Revolut X.